**Which field in the response confirms that Claude saved my turn to the message thread?**

There is no such field. With message threads, the Messages API beta (header `message-threads-2026-08-12`) that keeps a conversation briefly on the server, neither a create response nor a continue response tells you whether that turn was stored. You learn the answer only when you send the next continue request. For that reason, your application remains the source of truth for the conversation. Record every message yourself, and write the replay path at the outset: the code that resends the full conversation, with `system` and `tools`, in a new create request once a continue request returns `thread_not_found`.